An organization can limit a `url` plugin marketplace to signed-in members of Claude Desktop on 3P without issuing another token, provided the marketplace sits on its inference gateway or bootstrap server. On the bootstrap origin, requests carry the bootstrap sign-in token or the headers from `bootstrapHeaders` and `bootstrapHeadersHelper`. On the gateway origin, they carry the inference `Authorization` bearer; a key delivered through `x-api-key` won't work. No other origin gets a credential. When nothing is available to send, the request is skipped and the reason appears in the diagnostic report. The marketplace entry setting for this behavior is:

```json
"credentialKind": "inferenceCredential"
```